Amara, a graduate student in public policy, has a folder of PDF reports and basic Python skills. Reference pages about the Claude API leave her unsure where to begin, and she learns best by running a working example and changing it piece by piece.

The Claude Cookbooks suit that way of learning. As a reference answer in the Claude Cookbook guide on retrieval augmented generation (published July 2, 2024) described them, they provide interactive Jupyter notebooks that demonstrate API functionality, such as PDF uploads and embeddings. A Jupyter notebook is a document that combines explanation with code cells that can be run.

She can begin with a notebook that demonstrates PDF uploads, run its cells, and swap in one of her reports. A notebook on embeddings is a next step if she wants to search across the whole folder.